The scArches reference (`scarches_mapping.md`) in the scvi-tools skill of Anthropic's bio-research plugin has a table on when to use scArches, or single-cell architecture surgery. It pairs four scenarios with approaches. Mapping a query dataset to an existing atlas calls for scArches query mapping, and extending an atlas with new data calls for scArches model surgery. When no pre-trained model is available, it says to train scANVI from scratch. When the query is very different from the reference, it says to consider retraining.